Two testers of a construction-estimating app compare notes after connecting their companies to pay for Claude usage. One was asked which organization to use, and the other never saw that question and filed a bug. Both saw normal behavior for Linked billing, a beta feature of Claude Platform OAuth. The approval page leaves out **Select an organization** when the person belongs to just one Claude Platform organization. An organization that has only a Claude subscription is not counted, so someone with one Claude Platform organization plus a subscription-only organization also skips the screen. A member of several Claude Platform organizations can be shown the screen even if only one is able to link, and in that case the ones that can't link are listed too. The bug can be closed.